Clearing tool uses from the context of a Claude API conversation is done with context editing, which the Anthropic C# SDK offers in beta on `client.Beta.Messages.*`. Three optional settings shape the edit: an input-token trigger (`Trigger`), a count of tool uses to keep (`Keep`), and a minimum of input tokens to clear (`ClearAtLeast`). They belong to `BetaClearToolUses20250919Edit`, which is listed in the `Edits` of a `BetaContextManagementConfig`:

```csharp
ContextManagement = new BetaContextManagementConfig { Edits = [new BetaClearToolUses20250919Edit { Trigger = new BetaInputTokensTrigger(30000), Keep = new BetaToolUsesKeep(3), ClearAtLeast = new BetaInputTokensClearAtLeast(5000) }] },
Betas = ["context-management-2025-06-27"]
```